"Where do I even begin?" asks the only engineer at a furniture retailer, who wants Claude to write product listings that follow house rules and wants proof that the instructions help.

Evaluation-driven development of an Agent Skill (a `SKILL.md` of instructions that Claude loads when relevant) supplies a five-step route:

1. **Identify gaps.** Run Claude on representative listing tasks with no Skill, and document the specific failures or missing context.
2. **Create evaluations.** Build three scenarios that test those gaps.
3. **Establish a baseline.** Measure how Claude performs without the Skill.
4. **Write minimal instructions.** Add only enough content to close the gaps and pass the evaluations.
5. **Iterate.** Run the evaluations, compare the results against the baseline, and refine.

The baseline from step 3 is the engineer's point of comparison, and step 4 keeps the Skill limited to failures that were actually seen.